**Worked example: search the web or ask the person?**

A developer is learning the Claude Agent SDK and wants to see two ways an agent can gather what it needs before producing something. She picks two demos from Anthropic's `anthropics/claude-agent-sdk-demos` repository and runs them locally, since they are not meant for production or for use at scale.

*First case: facts that are on the web.* She tries the Resume Generator. The demo runs web searches on a person's name, looking at LinkedIn, GitHub and news, and then assembles the findings. The output is a resume of one page in `.docx` format.

*Second case: preferences that only the user knows.* A branding choice is a matter of taste, so she turns to AskUserQuestion Previews, a branding assistant. Here plan mode steers Claude toward clarifying questions before it acts, and those questions come with AskUserQuestion options to choose from.

She traces how a question reaches the screen. It starts at the SDK's `canUseTool` callback and makes a round trip to the browser over WebSocket. She also notices that the options are not plain text labels. Because the demo opts in to `previewFormat: "html"`, every option includes a styled HTML mockup, and the app renders it as a visual preview card.

*Result.* For her own prototype, which offers users a choice among visual styles, she studies AskUserQuestion Previews further. She keeps the Resume Generator as her reference for turning search results into a `.docx` file.